`Client`, `MantleClient`, `Vertex\Client` and `Foundry\Client` are the four client classes in Anthropic's official PHP SDK, and each one connects to a different service that offers Claude. `Anthropic\Client` talks to the Claude API. `Anthropic\Bedrock\MantleClient` targets the Messages-API endpoint on Amazon Bedrock. `Vertex\Client` handles Google Vertex AI, and `Foundry\Client` handles Microsoft Foundry. The imports look like this:

```php
use Anthropic\Client;                // Claude API
use Anthropic\Bedrock\MantleClient;  // Amazon Bedrock
use Anthropic\Vertex;                // Vertex\Client
use Anthropic\Foundry;               // Foundry\Client
```

The first two are created with `new`. The Vertex and Foundry classes have private constructors and are built with `fromEnvironment()`.